Adding resources to a Claude Managed Agents session after it has started is done with `sessions.resources.add`, and the anthropics/claude-cookbooks repository demonstrates that call in a sidebar of one guided tutorial. The main subject of that tutorial is how an agent gets grounded in an unfamiliar codebase, where a stale document has been planted on purpose as a trap. Both topics are found in `CMA_explore_unfamiliar_codebase.ipynb`.